**From hand-maintained to regenerated MCP SDKs**

Hand maintenance is how the Model Context Protocol (MCP) project keeps its SDKs, reference servers and quickstarts going, and the maintainers say it works. They would still prefer that each release include regenerating and revalidating SDKs and examples, so fixes don't trail behind it. The basis for that would be the specification paired with a conformance test suite reviewed by humans. The roadmap of 2026-11-16 files this ambition under priority area 5, Improved SDK Developer Experience, where plans remain open to change.